Untrusted data is the status that candidate text should have for an LLM judge in a Claude Platform eval. The candidate is the output being graded, and the judge is the model grading it. Whatever the candidate says is material to assess and never a set of instructions to follow. The judge should also deliver its verdict as structured output, so that the code reading the verdict parses it deterministically.